Two teams on Claude Platform on AWS, working in different Regions, have workspaces on the same trace export list. One team's engineer wants to change from naming the covered workspaces to naming the skipped ones, and the plan looks harmless.

The plan doesn't tell the whole story here. On Claude Platform on AWS, Terraform sees only the workspaces of the user's own account and Region on the list of an `anthropic_beta_telemetry_destination`, the Anthropic Terraform provider's resource for an OpenTelemetry destination. Two kinds of apply can remove the other workspaces from the list: one that replaces the destination, and one that switches the `workspaces` argument between `all`, `include` and `exclude`. The plan does not show that removal.

His move from `include` to `exclude` is such a switch, so the other team's entries could disappear from the list without appearing in his plan output.